When baseline output becomes cheap to make, a work's purpose and its specificity become the differentiator. Lower costs in Time, Effort, and Resources therefore raise the importance of Creative Expression, Human Connection, and Distinctiveness, the three dimensions of the Creative Value Lens. This point is taught in the Claude Academy course "AI Fluency for creative work".